**Why fixing the model first can miss the best setup**

Choosing a Claude model, locking it in, and only then adjusting effort and thinking assumes that the ranking of models holds at every setting. It need not hold. A small model working at high effort may lose on both axes to a bigger one at low effort, or it may win on both. For that reason a measured latency search on the Claude API, which weighs many changes against each other on an eval, treats the three settings as one space and sweeps them jointly.